**Overrides and a classifier with no answer**

If a classifier read by a Claude Approvals override ends its run with no answer, Approvals stops reading at that override and applies the rule's own verdict, so put the strict verdict on the rule. To catch a missing answer in `.claude/approvals.yml`, add an override that tests for `= error` or `= incomplete` above the overrides that read the answer.

```yaml
verdict: { claude: comments, seats: 2 }
override:
  - { if: "claude/code_review = error", verdict: { seats: 3 } }
  - { if: "claude/code_review = pass", verdict: { claude: approves, seats: 1 } }
```

A pull request's author can force a result to `error` or `incomplete`, even after an answer such as `fail`.